# Before and after: a system prompt for a vendor-comparison tool on Claude Sonnet 5.5

A research product on the Claude API asks Claude Sonnet 5.5 to compare shipping carriers while an analyst follows along. The product supplies a search tool. Its original system prompt reads:

```text
You compare vendors for analysts. Minimize tool calls.
Hold all findings for the final response.
```

Two complaints come in: some fees in the reports are out of date, and analysts see nothing until the end.

**Outdated fees.** In chat and knowledge work, Claude Sonnet 5.5 at times relies on training knowledge where a web search would reveal a change in what is allowed, required, or charged. Research and support products are the most exposed. The first repair is deleting wording that discourages tools, which covers "minimize tool calls" here and "only use tools when strictly necessary" elsewhere. Because a search tool is available, an instruction to use it is added next.

**No interim reporting.** The second line suppresses updates and is removed. In its place goes a request for updates at set points. Claude Sonnet 5.5 follows such requests, and they help most when a human is in the loop, as the analyst is.

The revised prompt:

```text
You compare vendors for analysts.

Use the search tool to check specifics that may have changed since your training, such as what is allowed, required, or charged, even when you feel confident. For researched work such as a report or a comparison, gather current sources rather than writing from your training knowledge.

Before your first tool call, say in one line what you are about to do. End with a short recap.
```